**Q: How did Brainlabs get more consistent SEO audits out of Claude?**

The media agency built an SEO audit skill, a custom extension to Claude, that its SEO team refined across thousands of iterations. It rests on a context layer drawn from over a decade of agency work. Audits used to vary in quality depending on which strategist ran them, according to Anthropic's case study. Global CEO Dan Gilbert said the skill "captures the full universe of what to look for and what good looks like," and added: "It doesn't rely on what any one strategist happens to remember on the day." Brainlabs' audit skills alone number in the dozens, and each has its own context layer.